An assistant principal is about to observe an eighth-grade history class taught from a tiered lesson. She wants to know what the teacher's planning document will contain and where to look first.

If the plan came from the `k12-lesson-differentiation` skill in Anthropic's k12-teacher-skills GitHub repository, its shape is set by a template in `references/social_studies.md`. The skill adapts an existing lesson into below, at and above tiers. Its teacher plan (`id: teacher_plan`) runs at most 3 pages and is titled "Differentiation Plan: [Lesson Title]". The sections come in this order:

1. Learning Objective
2. Differentiation Overview
3. Tier Design
4. Formative Check
5. Anchor Activity
6. Flexible Grouping
7. Why this works (1)
8. Why this works (2)
9. Next Steps

Each heading in the template becomes one section of the document. The two "Why this works" sections are required and cannot be dropped to save length.